The Claude Console is where an organization can check its Claude API usage tier and its current rate limits. Anthropic pointed API customers there on June 26, 2026, when it announced higher rate limits and the three tiers Start, Build, and Scale. Organizations did not need to do anything for the change, in Anthropic's words: "You don't need to do anything."